**Q: I keep hearing about workflows in Claude Code. Do I need to learn some scripting API first, and when are they worth using?**

You don't write the script yourself. A dynamic workflow in Claude Code is a JavaScript script that orchestrates many subagents (workers that Claude spawns), and Claude writes and runs it when you describe the task in a prompt, for example one that begins "use a workflow to ...".

Two situations suit it best: the task is larger than one agent can hold in context, or the same step has to run across many items. Dynamic workflows are available on all paid plans, with Anthropic API access, and on Amazon Bedrock, Google Cloud's Agent Platform, and Microsoft Foundry. On Pro, turn them on from the Dynamic workflows row in `/config`.